Before the Claude API can deliver OpenTelemetry spans for your model requests and tool uses, it has to know where to send them and how to authenticate there. You supply your observability platform's OTLP endpoint along with credentials that the endpoint accepts, an API key being one example. Claude Platform calls this configuration a destination, and adding one is how you start receiving spans.